**Should I pause the cost review until we've built usage logging? Our Claude integration currently throws `response.usage` away.**

No need to wait. Continue with an estimate drawn from the request-building code: prefix size, tool schemas, loop depth, output length, model and effort, and existing caching. Alongside that, list per-request `response.usage` logging as a change in its own right. It counts as a free win, the category of changes that don't reduce output quality, as opposed to tradeoffs like lowering effort or switching models. Once the logging ships and has captured a representative day, cache hit rate, the input/output split and thinking-token spend become measured values. Until then, make sure the report presents its sizes as estimates.